Having opened a session of his ferry-timetable agent in the Console, a developer sees the conversation but still has questions: what it cost, which files it could reach, and which tools failed. He is about to go back to the terminal.

Those answers are one keystroke away. The Console session viewer for Claude Managed Agents, available to Developers and Admins only, has a side panel called the **Inspector**. Pressing `d` toggles it open or closed. It has five tabs:

1. **Session**, for details, metadata and cumulative cost against the budget.
2. **Events**, for raw events in server order.
3. **Tools**, for call counts, failures and median duration.
4. **Resources**, for mounted files, repos, memory stores, outputs and skills.
5. **Threads**, for per-thread status, context size and cost.

His three questions map to Session, Resources and Tools.